Teams at Viktor's manufacturing company create new plugin repositories on the internal GitHub Enterprise server almost weekly. Each time, he edits the list of catalogs Claude Code is permitted to use, and he is tired of the tickets.

A `hostPattern` entry in `strictKnownMarketplaces`, the managed-only allowlist of plugin marketplace sources, removes that chore. It allows every marketplace on an internal GitHub Enterprise or GitLab server without listing each repository. The entry requires a `hostPattern` field containing a regular expression:

```json
{
  "strictKnownMarketplaces": [
    { "source": "hostPattern", "hostPattern": "^github\\.example\\.com$" }
  ]
}
```

The anchors matter. Claude Code matches the regex anywhere in the marketplace host, so an unanchored pattern also accepts longer hostnames that merely contain the text. Starting with `^` and ending with `$` makes it match the whole host.